`"ended"` as a `processing_status` on the Claude API's Message Batches API means that the batch of asynchronous requests has finished processing. It does not mean that every request succeeded. In the Anthropic Python SDK, `request_counts.succeeded` and `request_counts.errored` on the retrieved batch give the totals, and each separate result carries its own outcome type.

```python
batch = client.messages.batches.retrieve(message_batch.id)
if batch.processing_status == "ended":
    print(f"Succeeded: {batch.request_counts.succeeded}")
    print(f"Errored: {batch.request_counts.errored}")
```